Developers using Claude Managed Agents can choose which tools' results supply URLs that may be fetched. Four object types express the choice: "all", "none", "only" and "except". The first two can also be written as plain strings, so `"none"` is shorthand for the following:

```json
{ "type": "none" }
```

API responses present the value as an object. In the beta Agents API this filter is `BetaManagedAgentsWebFetchURLSourceToolFilterParams`.